**Two kinds of 400 during a migration**

A recipe-planning chatbot is being switched from uploading its whole history to uploading only new messages. Testing turns up 400 errors, some with a machine-readable code and some without.

The team is adopting message threads, a Messages API beta that uses the `thread` parameter and the header `message-threads-2026-08-12`. When `error_code` is `thread_unsupported_request`, the request relies on a feature or an organization setting that threads don't support. Either drop that feature from the request, or send the full conversation with no `thread`.

Other 400 errors on `thread` requests carry no `error_code` at all. For example, a continue request gets one if `previous_message_id` is missing, or if it includes `system` or `tools`. The thread keeps those two values from the create request, so the chatbot must omit them on later turns. Its error handler also has to tolerate an absent code.